**Troubleshooting: A Shared Claude Code Remote Control Link Still Opens After You Closed the Terminal**

**Symptom.** You shared a Claude Code Remote Control session by link, finished your work, and closed the terminal or turned off Remote Control. A recipient reports that the link still opens and that it shows messages written after you sent it.

**Cause.** Both behaviors are expected. None of these actions ends a share:

- closing your terminal
- turning off Remote Control
- archiving the session
- leaving or being removed from the organization, when the link was shared as **Team**

A share is also not frozen at the moment you copied the link. Messages added to the session afterward are visible to recipients for as long as sharing stays on.

**Fix.** Change the session's visibility back to **Private**. That is how you stop sharing, and the time to do it is before you move on from the session or from the organization.

**What recipients could read in the meantime.** Beyond the conversation and tool results that any shared session shows, a Remote Control session exposes two further things:

1. The contents of files that Claude read on your computer during the session. This is not limited to the folder where you started the session; files outside it count too.
2. Text and screenshots of pages that Claude opened during the session through the Claude in Chrome extension, including sites where you are signed in.

If you kept working after sharing, review the later part of the session as well as the part that existed when you sent the link.